Three resources have to exist in an Anthropic organization for a Google Cloud workload to federate into the Claude API: a federation issuer, an Anthropic service account and a federation rule. Someone with permission to create them has two routes. One is to send their values to the Admin API. The other is a guided wizard in the Claude Console that builds all three. To reach that wizard, go to `platform.claude.com/keys/workload-identity` (the Workload identity page), press **Connect workload**, and pick the tile labeled **Google Cloud**. The feature being set up this way is Workload Identity Federation (WIF).